**My Claude agent has file editing and a shell. It's about to run much longer with nobody watching. What's missing from the toolset?**

Ways to verify its own work. The longer an autonomous task gets, the more Claude has to confirm correctness without a person giving continuous feedback, so supply tools that make this possible. If the project has a user interface, Claude benefits from a tool that lets it check UI work. The computer use tool, the browser use tool, and a browser automation MCP server are all helpful choices for that purpose. Providing verification tools is one of the recommended practices for Claude tasks that span multiple context windows.